**Event-driven notifications in MCP**

Event-driven is the term for how Model Context Protocol (MCP) notifications are timed: the MCP server decides when to send them, based on changes to its internal state. Notifications are messages that inform a client of a change. For example, a server whose existing tools were modified can send `notifications/tools/list_changed` to clients that subscribed to that event type with `subscriptions/listen` in protocol version 2026-07-28. This design makes MCP connections dynamic and responsive.